**JSON Schema features supported by Claude Agent SDK structured outputs**

Structured outputs in the Claude Agent SDK, where an agent returns JSON validated against a schema, accept standard JSON Schema features. All basic types are covered: object, array, string, number, boolean and null. The keywords `enum`, `const` and `required` work as well, along with nested objects and `$ref` definitions. This list isn't exhaustive, and some JSON Schema limitations apply. The TypeScript schema below nests objects inside an array and marks fields as required.

```typescript
const todoSchema = {
  type: "object",
  properties: {
    todos: {
      type: "array",
      items: {
        type: "object",
        properties: { text: { type: "string" }, line: { type: "number" } },
        required: ["text", "line"]
      }
    }
  },
  required: ["todos"]
};
```